**Account flag is on. Is AWS done?**

*Our admin enabled outbound web identity federation, so I told the team the EC2 fleet can now get tokens for the Claude API. Did I speak too soon?*

A little. The flag covers the account, but the IAM role that the workload runs as also needs permission to request the token. For STS-based Claude Workload Identity Federation, that role must be allowed the `sts:GetWebIdentityToken` action, with `"Resource": "*"`. Attach this policy to your EC2 instances' role; the same one works for a Lambda function or an ECS task:

```json
{
  "Version": "2012-10-17",
  "Statement": [
    {
      "Effect": "Allow",
      "Action": ["sts:GetWebIdentityToken"],
      "Resource": "*"
    }
  ]
}
```